Elise, a market researcher, notices that after her company's switch away from Claude Enterprise, her chats live on her laptop. She tells a colleague that Claude must now run entirely on the machine, so the survey spreadsheet she attached never leaves it.

She has the storage right and the processing wrong. Her company uses Claude Desktop on 3P, which is Claude Desktop connected to a third-party inference provider such as Amazon Bedrock, Google Cloud's Agent Platform, Microsoft Foundry, or an LLM gateway. In this setup, conversation history, projects, and memory are stored on the user's computer. Prompts, responses, files, and tool outputs still go to the organization's inference provider.

So the record of Elise's conversation and her project stay on the laptop, while the questions she types and the spreadsheet she attaches are sent to the provider her company configured.